**Parser question: what should the default branch do if the Purview label result on a project upload has a `type` I've never seen?**

Treat it as an answer that is not known. This applies to `purview_sensitivity_labels` on the `claude_project_document_uploaded` activity in the Compliance API feed (`GET /v1/compliance/activities`), the field that reports the Microsoft Purview sensitivity labels of the file a document's text was extracted from.

The listed forms are `Found`, `NotApplicable`, `Unreadable` and `NotChecked`, and the field can be null or absent. If your code meets a `type` it doesn't recognize, don't map it to "unlabeled": only `found` with an empty `labels` means that no label was found in the file. Send the unrecognized case to an "unknown" outcome.